"More voice and dictation languages" is an entry that Anthropic posted in the Claude changelog on December 17, 2026, labeled Beta. It announced that two of Claude's speech features, voice mode and dictation, had begun working in more languages. Voice mode lets a person talk with Claude, and dictation lets a person speak a prompt. The expansion came as a beta on all plans, and its stated aim was to let people use both features in more of the languages they use.